**Q: I maintain a few skills in the small-business plugin. Am I correct that my SKILL.md should only point to the style guide, with no CSS pasted in?**

Correct. The `artifact-style.md` file in Anthropic's small-business plugin says the house style must not grow SKILL.md files, the files that hold each skill's instructions. A skill's delivery step is a single line:

```text
Render the result using the house artifact style (`../../shared/artifact-style.md`)
```

Along with that line, name the specific components the skill uses, for instance the stat tile, the table or the checklist with progress. All of the CSS and component detail stays in the one shared file, `small-business/shared/artifact-style.md`, and none of it is copied into individual skills.